A cluster rule at a power utility rejects changes to stored credentials, and it has stopped one step of a migration for the company's outage-report agent. The agent runs on self-hosted Claude Managed Agents on Google Kubernetes Engine (GKE). Step 6 of the Agent Sandbox move to `v1beta1` updates owner references so that deleted sandboxes don't leave volumes and Secrets behind, and an admission policy refuses its Secret edits.

The way through is to run the loop without `secrets,`, once for each environment's namespace:

```bash
for object in $(kubectl -n cma get pvc,pods,services -o jsonpath='{range .items[?(@.metadata.ownerReferences[0].apiVersion=="agents.x-k8s.io/v1alpha1")]}{.kind}/{.metadata.name} {end}'); do
  kubectl -n cma patch "$object" --type=json -p '[{"op":"replace","path":"/metadata/ownerReferences/0/apiVersion","value":"agents.x-k8s.io/v1beta1"}]'
done
```

This creates a recurring task. Each time a sandbox that predates the move is deleted, also delete the Secrets whose names start with `<sandbox-name>-nonce`. If those Secrets remain, that sandbox's session cannot get a new sandbox.